Thinking ahead of nearly every reply is the expected pattern for one combination of model and setting in the Claude API: Claude Fable 5.2 at `high` effort and above. Thinking means the work Claude does before answering, and effort governs token spending across the response. "Almost every" is not "every", so an occasional Claude Fable 5.2 reply can still come without thinking at those levels.